**A sparse profile over a forced fit**

"A profile built from a forced fit is worse than a sparse profile built from what's actually true." That reasoning, from Anthropic's claude-for-legal law-student plugin, governs setup for people such as part-time evening students, dual-degree students, visiting scholars or foreign-trained attorneys preparing for a US bar. Such a user describes freely what they are studying, their schedule and what is on the horizon, and Claude is instructed to write the profile from that account, marking each template field as filled, adapted or left empty. The instruction belongs to the `/law-student:cold-start-interview` skill.